Text travels in blocks in both directions when a Go program talks to the Claude API. For the reply, a loop over `message.Content` prints only those blocks for which `block.AsAny().(anthropic.TextBlock)` reports `ok`. For the question, the string first becomes a text block, and that block is then wrapped as a user turn inside `[]anthropic.MessageParam`. The Anthropic Go SDK's inner helper for this is `anthropic.NewTextBlock`, and the outer one is `anthropic.NewUserMessage`.

```go
// Reading the reply
for _, block := range message.Content {
	if textBlock, ok := block.AsAny().(anthropic.TextBlock); ok {
		fmt.Println(textBlock.Text)
	}
}
```

```go
// Building the question
messages := []anthropic.MessageParam{
	anthropic.NewUserMessage(anthropic.NewTextBlock("What is a solar inverter?")),
}
```